RingCentral Chat, a Beta plugin that connects Claude to RingCentral Team Chat, handles shared artifacts as well as messages. Its "Event & Task Management" feature lets users create, retrieve and update these items from Claude. The listing names team tasks, notes, calendar events and code snippets among them, and gives the purpose as keeping team workflows organized.